**Handover memo: three things to know before running our Claude Admin API scripts**

You are inheriting the Python scripts that manage our Claude Console organization through the Admin API. These are the points that took me longest to learn.

**Start every session by asking which organization you reached.**

```python
import anthropic

client = anthropic.Anthropic()

organization = client.organization.retrieve()
print(f"id: {organization.id}")
print(f"name: {organization.name}")
```

No credential appears in that code, because the default client reads it from the environment. An Admin API key belongs in `ANTHROPIC_API_KEY` and an access token belongs in `ANTHROPIC_AUTH_TOKEN`. Either one works for this call, and the key wins if you have set both.

**When someone asks for "developer access", find out which level they mean.** An organization role and a workspace role are two settings with two sets of methods. The first line below sets `role` for the organization. The second sets `workspace_role`, which governs access to one specific workspace and takes values such as `workspace_developer` or `workspace_admin`.

```python
client.organization.users.update("user_01WxYzAbCdEfGhJkMnPqRsTu", role="developer")

client.organization.workspaces.members.add(
    "wrkspc_01JwQvzr7rXLA5AGx3HKfFUJ",
    user_id="user_01WxYzAbCdEfGhJkMnPqRsTu",
    workspace_role="workspace_developer",
)
```

Run both with the access token exported and `ANTHROPIC_API_KEY` unset.

**Never build the full key list workspace by workspace.** A key scoped to the organization can work in several workspaces, and `client.organization.api_keys.list` hides it under any `workspace_id` filter. Adding the default workspace to the loop does not help, since that ID returns only keys scoped to the default workspace. Call the method with no `workspace_id`, and you get every Developer API key that your credential can list.